**Q: I told Claude my wife is into skincare and the gift ideas felt a bit generic. What am I doing wrong?**

Nothing is wrong exactly, but you gave Claude a category, and details work better. "Really into skincare lately" is a good start. "Just started using retinol and complains about dry winter skin" is better, because it tells Claude what she uses and what bothers her.

The more specific your context, the more targeted Claude's gift suggestions become. Even small details help it move past generic category gifts toward items that show you've been paying attention. Go back to the conversation, add what you've actually noticed about her routine or complaints, and ask for suggestions again.